A legal operations manager has about three hundred leases and a fixed list of columns to fill in for each. He is unsure whether to send them to an outside review product.

The ai-tool-handoff skill in Anthropic's corporate-legal plugin tells Claude to try the plugin's own review first:

```
/corporate-legal:tabular-review
```

For anything the user's environment can handle, such as a few hundred documents and a defined column schema, the skill says native tabular review is faster to set up, has no per-document cost and keeps the work product local. Handing off to Luminance or Kira is for other cases: the corpus is genuinely too large, the team already has a license and workflow, or the matter requires a tool with a validated provenance chain. If none of those describes the manager's leases, tabular review is the starting point.